**Cheapest main model that still plans well? Using Claude Code.**

Among advisor pairings, that's a Haiku main model with an Opus advisor. The advisor is a second model Claude consults at key moments, so you keep the lowest-cost main model and get strong planning from Opus. Expect it to cost more than Haiku alone, but less than switching your main model to Sonnet or Opus.

```
/advisor opus
```

Haiku 4.5 accepts Opus as advisor generally, while Haiku 5.5 accepts Opus 4.7 or later and needs Claude Code v2.1.293 or later. The advisor is deprecated and turns off in January 2027 unless `CLAUDE_CODE_ENABLE_DEPRECATED_ADVISOR` is set to `1`, which requires v2.1.353 or later.